**Questions and Answers on "Patterns and troubleshooting"**

"Patterns and troubleshooting" is Chapter 06 of Anthropic's "The Complete Guide to Building Skills for Claude."

**Which patterns does the chapter cover?**
There are five: sequential workflow orchestration, multi-MCP coordination (MCP being a connection to an outside service's tools), iterative refinement, context-aware tool selection, and domain-specific intelligence.

**Where did they come from, and are they mandatory?**
The guide says they emerged from skills created by early adopters and internal teams. It describes them as "common approaches we've seen work well, not prescriptive templates."

**Why does an upload fail with "Could not find SKILL.md in uploaded folder"?**
The cause given is that the file is not named exactly SKILL.md. The name is case-sensitive, so the file should be renamed to match it precisely. Running `ls -la` verifies the fix, since its output should show SKILL.md.

**What does "Invalid frontmatter" mean?**
It signals a YAML formatting issue in the frontmatter, the block containing fields such as `name` and `description`. The guide shows two common mistakes, missing delimiters and unclosed quotes, next to a correct version:

```yaml
# Wrong - missing delimiters
name: my-skill
description: Does things

# Wrong - unclosed quotes
name: my-skill
description: "Does things

# Correct
---
name: my-skill
description: Does things
---
```

**How do the two upload errors differ?**
The first concerns what the file is called, and the second concerns how the YAML frontmatter is formatted. The guide lists both under the heading "Skill won't upload."